**Gmail connector: authentication and data access**

The Gmail connector has you authenticate directly with your Google account. Claude accesses only data from the Google account you connected, and it retrieves the minimum information needed to answer your question. Your existing Gmail permissions apply as well, which means Claude can search only the email you can access.